Creating a Claude Tag bundle does not by itself give Claude any access in Slack, because a new bundle applies nowhere. It takes effect only where an admin adds it: all of **Slack**, one workspace, one channel, or a set of channels matched by name (that last option needs an Owner). Each of these targets is called a place. An admin can add one starting from the bundle's page or starting from the page of the workspace or channel.